**Q: I'm looking through the Funnel plugin before adding it to Claude. Am I right that three of its tools have to do with workspaces?**

Yes. Three tools in Funnel's Claude marketplace listing refer to workspaces in their names:

- `list_workspaces`
- `load_workspace`
- `get_workspace_context`

The first uses the plural "workspaces", while the other two use the singular "workspace". All three belong to the 11 Funnel tools whose names lack the `measurement_` prefix, out of 24 tools in total. Funnel is a cross-channel marketing analytics plugin, and its listing gives these workspace tools by name only, without parameters or a description of each one.